**Five areas for evaluating Claude Code usage**

Pricing breakdowns across different plans and real usage patterns, indicators of developer efficiency, a framework for working out return on investment (ROI), a telemetry setup and automated reports are all collected in one guide about Claude Code. Its headings for them are Cost Analysis, Productivity Metrics, ROI Calculations, Telemetry Setup and Automated Reporting. These five areas make up the Claude Code ROI Measurement Guide in the GitHub repository anthropics/claude-code-monitoring-guide.